`external_key_id` is the Workspace field that attaches a customer-managed encryption key, and on Claude Platform on AWS the attachment includes a check. The key is validated against the Workspace at the moment it is attached. As a result, a problem with the key policy is reported as an error on the request that attaches the key. The Anthropic Terraform provider describes this in its `anthropic_beta_workspace` reference.